An engineer at a podcast hosting service opens the organization's security review page in claude.ai to record a sign-off and finds it empty. A notice says to ask an organization owner, but the Owner she knows is on a flight.

The Security posture page has been turned off. In that state, every member who can see the page gets no results and sees **Security Center is off**. What else appears depends on access. Owners, Primary owners, and members whose custom role has **Owner access** see a **Turn on** button. A member whose only access comes from the **Security posture** row, through **Can view** or **Can manage**, gets no button and sees the notice instead.

She need not wait for the flight to land. Although the notice names an organization owner, a Primary owner or a member with **Owner access** can also turn the page on.